**Q: Which identifiers does `slack_grid_channel.slack` give me in the Claude Tag Slack workspace Terraform resource, and what do they look like?**

Two read-only strings, both of them Slack's own identifiers. In the Anthropic Terraform provider's `anthropic_beta_claude_tag_slack_workspace` resource (the provider is in public beta), `slack_grid_channel` is a settings level under `sources`, which reports where a setting comes from. Its nested `slack` block contains `channel_id` and `workspace_id`.

The `channel_id` string is Slack's identifier for the channel. It starts with `C` or `G`, such as `C0456EFGH`. The `workspace_id` string is Slack's identifier for the workspace the channel is in, and it starts with `T`, such as `T0123ABCD`. For the `guest_policy` setting, the full paths are:

```
sources.guest_policy.slack_grid_channel.slack.channel_id
sources.guest_policy.slack_grid_channel.slack.workspace_id
```